### Decoding a 400 that mentions a circular reference

*New to this. The Claude API rejected my request with `invalid_request_error`, and the message includes `Circular $ref detected`. My tool describes an org chart, where a manager has reports who can be managers too. What is it objecting to?*

Two things in your tool definition collide. First, its `input_schema` has a reference cycle: a recursive `$ref`, as when the manager definition points back to itself. Second, its `allowed_callers` lists a code execution version such as `code_execution_20260120`, which opts the tool into programmatic tool calling, meaning Claude calls it from code in the code execution container. Custom tools with a cyclic schema can't be enabled for that, so the request fails with the 400. The schema itself is acceptable for direct tool calling. Either remove the cycle or make the tool direct-only.